# Design note: choosing hostnames for a Linked billing app

**Context.** We're preparing a Linked billing app (Claude Platform OAuth, beta) for Anthropic's review. Our organization doesn't have invoiced billing and has proven no domains yet, so the Claude Console will ask for a DNS TXT record. The draft puts the homepage on `app.example.com`, the production redirect URI on `auth.example.com`, and a development redirect URI on `localhost`.

**Problem.** The app's domain comes from its homepage: the hostname minus a leading `www.`. A proven domain covers itself and what sits beneath it. `auth.example.com` is a sibling of `app.example.com`, so the draft homepage doesn't cover it.

**Decision.** Use `https://www.example.com` as the homepage. Its domain is `example.com`, which covers both subdomains. One proof is enough, and the domain stays proven afterward.

**Local redirect URI.** Keep it. Addresses on `localhost`, `127.0.0.1`, or `[::1]` are exempt from the homepage-domain rule and aren't checked for proof. Settle its value before launch, because editing it on a live app still triggers a review.

**Later moves.** A homepage or redirect URI edit on the live app is what prompts domain proof. The Console then examines all the app's domains and names those our proven domains don't cover. Redirect URIs on unrelated domains are allowed after such an edit if we prove each one.

**Risks when proving.** A record expires 30 days after it's first shown, and then we click **Get a new record** and add the replacement. If the dialog box shows a message instead of a record, such as one saying the organization already has 20 domain names, we're blocked until it's resolved, and Anthropic support can help.